**`ant beta:files list --scope-id`: complete as written?**

*Writing a shell script that shows what files a Claude Managed Agents session has. I've got `ant beta:files list --scope-id` plus the session ID. Missing anything?*

One flag. Listing a session's files with the `ant` CLI requires adding `--beta managed-agents-2026-04-01`:

```bash
ant beta:files list --scope-id "$SESSION_ID" --beta managed-agents-2026-04-01
```

`SESSION_ID` holds the ID of your Managed Agents session. The flag is needed because filtering a file list by session scope requires the Managed Agents beta header, even though the Files API itself is out of beta and otherwise needs none. It's the CLI form of sending `anthropic-beta: managed-agents-2026-04-01` on raw HTTP, or passing `betas: ["managed-agents-2026-04-01"]` to `client.beta.files.list` in the Anthropic SDK.